"If an agent wrote the change, what stops it from shipping it too?" A release manager asked this after his team began accepting machine-written code. Block's process, as described by Bradley Axen, its Head of AI Capabilities, in an October 2026 interview with Anthropic, has a fixed sequence. First, an AI agent is allowed to make the code change. Next, that change has to pass Block's security checks. Finally, two humans have to approve the deploy. Axen called this last step the dual-approval layer, and his claim is that it "makes it impossible for an LLM to push those kinds of changes on its own." The changes he meant are merges to main, production deploys, and related changes like feature flags, all of which Block leaves to people.